Enterprise Frontier Safeguards, abbreviated EFS, keeps encrypted copies of the prompts and responses that it covers. On Google Cloud's Agent Platform, where the feature is in beta, those copies are held in Cloud Storage buckets in the customer's Google Cloud project. Three limits apply. Only the endpoints and models listed in the setup guide from the Anthropic account team are covered. Batch prediction is not covered. Traffic that includes protected health information (PHI) must not use EFS.